**Q: Shares vs. installation settings in the Claude Enterprise Plugins API: same thing under two names?**

They're separate resources, and the dividing line is who owns the plugin.

Installation settings belong to organization-owned plugins. They describe who can use the plugin, and the API can read them, set them for the whole organization or one group, and remove them, under `/v1/organizations/plugins/{plugin_id}/installation_settings`.

Shares concern a member's own plugin and show who that member has shared it with. The API offers one endpoint for them, `GET /v1/organizations/plugins/{plugin_id}/shares`, and it is read-only. No Plugins API endpoint adds or removes a share, so an admin script can report on shares but can't edit them.